**Q: Four plugins, one marketplace repo. Can I send them all to the Claude plugin directory in a single submission?**

No, the developer portal at claude.ai/directory/manage takes one plugin per submission. In a marketplace repository that holds several plugins, validate and submit each plugin folder on its own. A plugin folder is a folder that contains `.claude-plugin/plugin.json`, so your repository needs four separate passes through the form, one for each such folder.

If you haven't narrowed the submission to a single plugin, the portal blocks you when you select **Submit for review** and shows the finding **Pick one plugin first**. Choose one plugin folder, select **Validate**, fix any blocking findings, submit it, and then repeat for the next plugin.